**Q: Anthropic's Product Design team and testing with Claude Code: what did they automate?**

Two things, according to Anthropic's article of July 24, 2025, "How Anthropic teams use Claude Code". First, the Product Design team used Claude Code, an agentic coding tool, to write comprehensive tests for new features. Second, the team automated Pull Request comments through GitHub Actions. In that setup Claude handled formatting issues and the refactoring of test cases automatically. Anthropic placed this example under testing and code review, describing unit-test writing and code review as two critical but tedious programming tasks that agentic coding tools are popular for automating.